A graduate student has read a full plate on a plate reader and wonders how one run with many wells should be organized. Each well has its own sample, settings and reading, and the run also needs a time.

In the Allotrope Simple Model (ASM) hierarchy shown by the Field Classification Guide, a reference in the instrument-data-to-allotrope skill of Anthropic's bio-research plugin, this data belongs in the `measurement-aggregate-document`. That document contains `measurement-time`, aggregate-level metadata and an array called `measurement-document[]` with one entry per individual measurement.

Every measurement document in the array holds three parts: a `sample-document` describing what was measured, a `device-control-aggregate-document` with the instrument settings, and the measurement fields themselves. For the student's plate, a well position such as "A1" goes into the `sample-document` as `location-identifier`, and the reading, for instance `absorbance`, sits among the measurement fields.